**Q: I'm new to Claude Managed Agents. What's the bare minimum I have to fill in to define an agent, and what else can I set?**

Only two fields are required in Claude Managed Agents (beta): `name`, a human-readable label, and `model`, the Claude model that powers the agent. Seven more fields are available when you need them:

- `system`: the system prompt for behavior and persona
- `tools`: the tools that the agent can use
- `mcp_servers`: MCP servers with standardized third-party capabilities
- `skills`: domain-specific context
- `multiagent`: handing work to other agents
- `description`: a statement of what the agent does
- `metadata`: any key-value pairs you like, for your own tracking

A system prompt is therefore not mandatory, and neither is a tool list.